**We can't avoid limiting how many images sit in user turns. How do we do the least damage to preserved thinking?**

Accept that the limit has a cost. Preserved thinking on the Claude API verifies replayed `thinking` blocks against the earlier conversation, and removing media from a past user turn is a history edit, reported as `media_stripped`. Each time the conversation crosses your cap and you strip, that is one edit.

When you cross the cap, strip down to the cap minus some headroom, which leaves room for new media before the next crossing. Make the strip deterministic, so the same history always yields the same result on replay. For tool-produced images there is a better route: return them in the `tool_result` and let server-side context editing clear them.